**Moving on with gaps when the budget runs out**

An incomplete map that states its gaps is judged more valuable than research that never produces a map. Acting on that reasoning, Claude is told to halt research once the budget in SKILL.md is hit, list every competitor that has not met its threat level's target under `gaps`, display the summary, and advance to Phase 3 with `current_phase="synthesis"`, without waiting for the user. The rule comes from the Research phase of asset-comps, a skill in Anthropic's anthropics/life-sciences repository.